The RT (Request Tracker) MCP server, a Claude marketplace plugin that connects to a live RT instance, includes these tools for searching and reading tickets:

```
search_tickets
get_ticket
get_ticket_history
get_transaction
get_ticketsql_grammar
```

They correspond to two capabilities in the plugin's description, which are searching tickets with TicketSQL and reading ticket details and history. TicketSQL is what the plugin uses for ticket searches, and it appears in the name of the last tool.